**Making Claude follow your project's conventions in GitLab pipelines**

A team using the beta Claude Code integration for GitLab CI/CD often wants Claude's proposed changes to match its coding standards, its review criteria and any rules particular to the project. The way to get that is to write them down in one file that Claude reads during each run and follows when suggesting changes. That file is named `CLAUDE.md`, and it goes at the root of the repository.